Marco has just compiled his first Model Context Protocol (MCP) server to `build/index.js`. It communicates over stdio, and he wants to poke at it right away in his terminal, before writing any file that describes his servers.

The MCP Inspector's TUI client, the Inspector's terminal interface, can be launched against an ad-hoc stdio server, meaning one named directly on the command line rather than in a catalog or config file:

```bash
npx @modelcontextprotocol/inspector --tui node build/index.js
```

The `--tui` flag selects the terminal interface, and what follows it, `node build/index.js`, is the command for Marco's server. From there he has the same interactive exploration of tools, resources, and prompts that the Inspector's web client provides, including the Tools tab (key `t`), which shows his tools and executes them with form-like inputs.